**Worked example: testing a header fix in the C# SDK's MEAI adapters**

Suppose a contributor to anthropic-sdk-csharp, Anthropic's official C# SDK, fixes how its two MEAI adapters build the `anthropic-beta` header, which is a comma-joined set of values. The repository's CLAUDE.md guide settles four choices along the way.

**Placement.** The fix applies to both adapters, so the test is added to `AnthropicClientExtensionsTestsBase`, whose tests run against each of them. Had the case concerned one flavour only, it would live in the corresponding derived class.

**Style.** Hand-written tests in this repository are plain xunit code in arrange / act / assert form. They do not inherit `TestBase`, which serves as the base for generated tests. `Xunit` is already available as a global using, and the async SDK call in the act step is given `TestContext.Current.CancellationToken`.

**Assertions.** This is request-shaping code, so the test gets its meaning from checking the exact wire request, both body and headers. The fixture uses a shape that the real API would accept, since fixtures should not enshrine ones that it would reject. If the headers are captured from a real socket, the expected value allows for their arriving comma-folded on one line.

**Versioning.** Assume that the fix is small but technically breaking. Adding `!` or a `BREAKING CHANGE:` footer would make release-please, the release tool, cut a major version of `Anthropic`, or a minor version in the case of a pre-1.0 platform package. Major bumps are rare and are a maintainer call, and a change of this size doesn't warrant one. The contributor leaves the marker off and describes the compatibility impact in the pull request.